**Q: single-agent-loop-kit audit: what gets flagged in each prompt?**

Four kinds of content, for every agent's prompt and the router's too:

1. Rules that are really hard limits.
2. Persona and tone instructions.
3. Instructions about other agents, for example "ask the router to call X first".
4. Rules that different teams added to the router prompt, along with any that contradict each other.

These come from Step 0 (Audit) of the skill in Anthropic's single-agent-loop-kit repository, a starter kit for folding subagents into one main agent loop. Claude records the four kinds under "Prompt notes" in the plan, so that they are ready when a subagent is later turned into a skill and tools in the main agent.